Confirm the disclosure date and route to filing immediately: that is the instruction when an invention became public at some point in the past 12 months. The urgency has two causes, since the one-year US period is already counting down and rights in other countries may be gone. Anthropic's invention-intake skill, in the ip-legal plugin of the claude-for-legal repository, labels this status with a yellow flag (🟡) and the words "Clock is running."